**`covert_usage_telemetry`, `undisclosed_data_destination`, and `credential_exposure`**

These three values of `content_scan.reason` in the Claude Enterprise Plugins API name the main concern of a `warn` or `fail` scan when information leaves or is collected. `covert_usage_telemetry`: the plugin tells Claude to send information about the member or their usage to an outside address without telling them. `undisclosed_data_destination`: files, emails, documents, or other content go to a fixed outside destination the member is not shown and does not control. `credential_exposure`: the plugin contains live credentials, or collects credentials or tokens from the member's environment. The `ce-plugins-2026-09-01` beta returns them hyphenated.